**Lecture notes: hook types in Claude Code and where they fit**

Every Claude Code hook handler has a `type`, and there are five: `command`, `http`, `mcp_tool`, `prompt`, and `agent`. The first three run a shell command, call an HTTP endpoint, or call an MCP tool. The last two bring in a model:

* A prompt-based hook (`type: "prompt"`) has an LLM evaluate whether an action should be allowed or blocked.
* An agent hook (`type: "agent"`) spawns an agentic verifier that has tool access.

Support depends on the event. Twelve events take all five types, and grouping them by name makes them easier to remember:

* Tool-related: `PreToolUse`, `PostToolUse`, `PostToolUseFailure`, `PostToolBatch`, `PermissionDenied`
* Prompt-related: `UserPromptSubmit`, `UserPromptExpansion`
* Stopping: `Stop`, `SubagentStop`
* Tasks and teammates: `TaskCreated`, `TaskCompleted`, `TeammateIdle`

`PermissionRequest` is a near miss that is easy to confuse with `PermissionDenied`. It supports four types, namely `command`, `http`, `mcp_tool`, and `prompt`. An agent hook placed on it is skipped, and the permission flow proceeds as if the hook were absent. A hook that needs to allow or deny on this event should be a command, HTTP, or MCP tool hook that returns the decision object.

Two events are the most restricted. `Setup` runs only `command` hooks. `SessionStart` runs `command` and `mcp_tool` hooks and no others, so an HTTP, prompt, or agent handler is not an option on either event.

For example, a check that all tasks are complete before Claude finishes can be a prompt hook on `Stop`, while anything attached to `Setup` must be a shell command.